**What does `402 linked_organization_billing_unavailable` mean, and is it the same as the customer being out of credit?**

For linked billing on the Claude API (beta), the meaning depends on timing. Before a reply starts, Anthropic can't bill the customer's Claude organization, for example because it's suspended, and the response gives no reason. After Claude has begun replying, the credit usually ran out, although a suspension can cut a reply too.

A non-streamed request returns HTTP `402` either way, so cover both cases: ask the customer to check their Claude account and billing status with Anthropic, and to buy credits on their Billing page. A customer who already has no credit when the request arrives gets a different code, `linked_organization_spend_limit_reached`.